**Q: I kick off long CI runs and walk away. Can Claude Code hear about the results and react without me pasting them in?**

Yes, that is what channels are for. In Claude Code, a channel is an MCP server that pushes events into your running session. Those events can be CI results, chat messages, alerts, webhooks or monitoring events, and Claude can react to them while you're away from the terminal.

The limit to plan around is that events only arrive while the session is open. If you want an always-on setup, run Claude in a background process or keep it in a persistent terminal. Channels are in research preview and require Anthropic authentication through claude.ai or a Console API key.